`metadata` closes the YAML frontmatter of the Field monitor agent definition in Claude Managed Agents. It holds one key-value pair, `template: field-monitor`, which tags the agent with the name of its quickstart template. The value is the same string as the quickstart's console key, `field-monitor`. In `agent.md` it looks like this:

```yaml
metadata:
  template: field-monitor
```